A technical lead is torn. His app needs careful thinking for its main answers and fast reactions for small hints, and he assumes he must pick one model and sacrifice one of the two.

Cove, a visual workspace for collaborating with AI, had the same requirement for both advanced reasoning and fast response time. It balanced them with a dual-model architecture, meaning two models assigned to specific functions. Claude 3.5 Sonnet handled much of the core reasoning. Claude 3 Haiku handled real-time interactions where speed and cost are key. The two ran in sequence, as co-founder and engineering lead Mike Chu explained: "After Claude 3.5 Sonnet generates an answer, we immediately trigger Claude 3 Haiku for quick suggestions, creating a seamless experience for users."